Players of a turn-based strategy game consult an advisor built on the Claude API, usually 15 to 30 minutes apart. The long rulebook in the prompt is marked for reuse, but the saved version has lapsed by the time a player returns.

Prompt cache entries live for 5 minutes by default. When that is too short, a 1-hour cache duration is offered at additional cost, and it is available on every platform that supports prompt caching. The developer enables it in the Messages API by adding `ttl` (the entry's lifetime) to the `cache_control` definition on the rulebook's last block:

```json
"cache_control": {
  "type": "ephemeral",
  "ttl": "1h"
}
```

The longer duration fits prompts used less often than every 5 minutes but more often than hourly. A prompt sent more frequently than every 5 minutes should stay on the 5-minute cache, which refreshes at no additional charge.